**A start-up script that should run for exactly one plugin agent**

Tomasz, a platform engineer, wants a script to run when his plugin's database helper starts, and for no similarly named helper. He isn't sure which name to write in the configuration.

In Claude Code, the `SubagentStart` and `SubagentStop` hooks in `settings.json` run commands when a subagent (a specialized assistant with its own context) begins or completes. Their matcher picks agents by name. For project-level and user-level subagents, the value is the `name` in the agent file's frontmatter. For plugin subagents, it is the plugin-scoped identifier, such as `my-plugin:db-agent`.

The colon in a scoped name causes Claude Code to evaluate it as an unanchored regular expression, one that isn't tied to the start and end of the name. Tomasz anchors it with `^` and `$` to match only that agent:

```json
{
  "hooks": {
    "SubagentStart": [
      {
        "matcher": "^my-plugin:db-agent$",
        "hooks": [
          { "type": "command", "command": "./scripts/setup-db-connection.sh" }
        ]
      }
    ]
  }
}
```